**One console for the desktop app and the Office add-in**

Priya runs IT for a logistics firm and already manages Claude Desktop for her dispatchers from the Enterprise Admin Console. The finance team now wants Claude inside their spreadsheets and email, and she has started drafting a separate configuration process for it.

She doesn't need one. An organization that manages Claude Desktop from the Enterprise Admin Console can manage Claude for Microsoft 365 there too. Claude for Microsoft 365 is the add-in that covers Claude for Excel, PowerPoint, Word, and Outlook. From the console, Priya can turn on sign-in from the add-in, which is off by default, and manage the add-in's settings. The switch is on claude.ai under Organization settings, Products, Office Agents, and she must be an Owner or Primary Owner of the organization.